**The eye icon next to Token**

The eye icon next to **Token** on an MCP tunnel's detail page in the Claude Console reveals the tunnel token, which must be handled as a secret. A deployment without programmatic access needs this token plus a certificate authority (CA) certificate that you generate and register on the tunnel, on top of the tunnel ID and domain. MCP tunnels on Claude Platform are in research preview.